**Q: Am I right that the Pyvar Credit Risk plugin for Claude does its calculations through an online API?**

Yes. The Pyvar Credit Risk plugin, listed in the Claude plugin marketplace, includes a skill named `pyvar-credit-risk`, and the listing describes that skill as running pyvar's 55 credit-risk functions on the live pyvar.com API. That is the same count of 55 functions that the plugin's headline advertises. The skill appears under the "What's included" heading of the plugin's page on claude.com, where it is labeled as a Skill.